**Q: If I pair Claude Managed Agents with Vercel's sandboxes, how do credentials get handled, and which side does what?**

Credentials never enter the sandbox, according to Anthropic's May 19, 2026 announcement. The Vercel Sandbox firewall injects them at the network boundary. Managed Agents, for its part, handles the model, tools and session state. Vercel is one of the supported providers for self-hosted sandboxes, the customer-controlled environments where agents execute tools, which were in public beta at that date. Anthropic describes Vercel sandboxes as combining VM security, VPC peering and bring your own cloud with millisecond startup time.